**Q: We log full request and response bodies on our MCP server. Anything to redact once we add file transfers with Claude?**

Yes. When your Claude connector uses the experimental `io.modelcontextprotocol/files` extension, keep these out of logs, traces, and error reports:

* Target URLs
* Target headers
* Form fields
* Inline file data
* An upload's `requestState`

A target is the object in your server's response that says where Claude sends or gets one file. A target URL that carries its own authorization, such as a short-lived signature, works for anyone who has it until it expires, so a logged copy is usable by whoever reads the log. The rule covers tracing and error reporting as well as ordinary log output, so check all three.